The conflict of interest policy in Anthropic's clinical-trial-protocol skill, Section 10.12 of the preliminary protocols it drafts, follows 21 CFR Part 54 (Financial Disclosure by Clinical Investigators). All investigators and sub-investigators disclose their financial interests. Investigators complete a financial disclosure form annually and at study completion and submit it to the sponsor. The sponsor maintains the disclosure records and submits them to FDA with the marketing application.